When the Claude button is hard to find in classic Outlook on Windows, start with the View tab: according to Microsoft, add-ins are available only with the Reading Pane at Right or Bottom. With a message selected, the Claude for Outlook add-in sits on the ribbon's Home tab or, failing that, under All Apps, which the Simplified Ribbon places behind its ellipsis button. A message opened in a separate window has its own ribbon, and that is where to look for Claude.